Once a program that manages a Claude Enterprise organization works with its new key, the old one can be removed. In claude.ai, look under **Organization settings** for **API**, or open https://claude.ai/admin-settings/api-access directly. This is the API settings page, where you delete an Enterprise Admin API key. It is the same page on which keys for a single Claude Enterprise organization are created.